**Code review: summarizing plugin scan overrides (Python)**

The function under review handles `claude_plugin_security_scan_override_updated` activities from the Claude Compliance API (`GET /v1/compliance/activities`). These record an administrator allowing a plugin version despite its security scan's verdict, or the revocation of that allowance.

```python
def summarize(activity):
    return {
        "approver": activity["allowed_by_user_id"],
        "event_time": activity["allowed_at"],
        "verdict": activity["scan"]["assessment"],
    }
```

**Approver.** `allowed_by_user_id` is null on an allow, because the administrator who allowed the version is that event's `actor`. Only a revocation fills the field, naming the administrator who had recorded the allowance. Branch on `action`.

**Time.** The label is misleading. `allowed_at` is when the allowance was recorded, and on a revocation it still refers to the recording of the revoked allowance. Call it what it is.

**Scan.** This line can crash. `scan` is an optional snapshot of the security scan in effect for the version at that moment, and it is null when the version had no scan or when the result could not be read.

**Verdict.** `assessment` is the Anthropic security scan's own verdict. The overall verdict is `combined_assessment`, which is never less strict than `assessment`, so report both. Each takes `fail`, `pass`, `unknown`, `unspecified` or `warn`. If we sort later, strictness rises from pass to warn to unknown to fail, which puts `unknown` above `warn`.

```python
def summarize(activity):
    scan = activity.get("scan")
    if activity["action"] == "allowed":
        approver = activity["actor"]
    else:
        approver = activity.get("allowed_by_user_id")
    return {
        "approver": approver,
        "allowance_recorded_at": activity.get("allowed_at"),
        "own_verdict": scan["assessment"] if scan else None,
        "overall_verdict": scan["combined_assessment"] if scan else None,
    }
```

One point remains: `approver` is an actor on allows and an ID string on revocations, so callers must handle both.